**Is `67% (2/3)` in a hillclimb report cell telling me that two of three test cases passed?**

Not cases. In a per-cell display, the fraction counts repetitions (reps) of the same case. For a binary metric run with `reps > 1`, the hillclimb report shows the rep-level pass rate, so `67% (2/3)` says the case was run three times for that variant and passed twice. The format depends on the kind of metric. Binary, pass-or-fail metrics get the percentage with the fraction, while float metrics are written as `mean ± sd`, the mean and standard deviation. Both displays are computed from the `scores` stored in `examples[].results` when the report renders.